The Claude API may accept a parameter that is missing from the typed params of your version of the beta Anthropic Rust SDK. You can send it anyway by attaching the name and value to params that are already built:

```rust
let params = params.extra_field("new_parameter", true);
```

After this line, `client.messages().create(params).await?` sends the request with the example parameter `new_parameter` set to `true`. The method for such untyped parameters is `extra_field()`.